After a refusal is rescued by a second model, a museum's visitor chat guide resets its request settings to defaults. The developer assumed that the beta option had finished its job once the handover succeeded, so the visitor's next question goes out with no beta header.

The reset is a mistake. The guide runs `claude-sonnet-5` on Microsoft Foundry with Resumable Messages, a beta feature under which another model might take over a turn that Claude refused. A `fallback` block in the `assistant` message marks that takeover. The `resumption-2026-10-08` beta header isn't limited to the request that was refused: it must stay on the later requests after the fallback too.

A simple fix is to store the header with the conversation's settings, so that follow-up questions carry it. Those later requests also send every complete block back exactly as the API returned it.